A product manager for a recipe app has to tell her developers which outside services to connect next quarter. A list of names would not help much. She needs to know where each candidate falls short, and then she needs something written that she can hand to the team.

The discover component of the Orbit by Postman API and MCP Server plugin, listed in the Claude marketplace, covers both steps. According to the listing, discover returns endpoints, the individual addresses an API exposes for requests, together with `evaluateGuide` fields that show what each API can and can't do. She can compare the candidates on those fields and choose.

Once she has chosen, discover can generate an integration task brief for the ones she picks, which gives her the document to pass to the developers.